**Q: We'd like Claude to run inside our pre-commit hook and CI jobs with nobody typing at it. What does the claude-code-setup plugin suggest for that?**

Its claude-automation-recommender skill recommends headless Claude, run with `claude -p`, for automated pipelines. It gives two examples:

```bash
# Pre-commit hook example
claude -p "fix lint errors in src/" --allowedTools Edit,Write

# CI pipeline with structured output
claude -p "<prompt>" --output-format stream-json | your_command
```

In the pre-commit example, the prompt asks for lint fixes in `src/` and `--allowedTools` lists Edit and Write. In the CI example, `--output-format stream-json` produces structured output that is piped to another command; `<prompt>` and `your_command` are placeholders for your own prompt and command.